**From one call to a conversation on Claude Sonnet 5.6**

A single Messages API exchange in Python needs little code. The call below satisfies the request rules of Claude Sonnet 5.6 with no `thinking` field at all:

```python
client = anthropic.Anthropic()

response = client.messages.create(
    model="claude-sonnet-5-6",
    max_tokens=4096,
    messages=[{"role": "user", "content": "Outline a plan to split this module"}],
    output_config={"effort": "medium"},
)

print(f"Stop reason: {response.stop_reason}")
for block in response.content:
    if block.type == "text":
        print(block.text)
```

The loop tests `block.type` because a response from Claude Sonnet 5.6 can hold thinking blocks as well as text. A program written for a model that ran without thinking must add this kind of handling. It also needs a higher `max_tokens`, since thinking spends output tokens, and it should begin at `low` effort in place of the `medium` shown here.

Effort deserves a deliberate choice, because no other request parameter controls how much Claude Sonnet 5.6 thinks. Setting `output_config={"effort": "low"}` minimizes thinking and lets the model skip it on simpler requests. The cost is that the model checks its work less.

A second turn introduces one more rule. When the follow-up request carries thinking blocks back to the model, everything positioned before those blocks has to match what was sent originally. Suppose the program tidies the first user message by changing "split this module" to "refactor this module" before resending the history. That edit sits ahead of the returned thinking blocks, so Claude Sonnet 5.6 can respond with a 400 error. The correction belongs in a new user turn, with the earlier turns left untouched.